**Decision Guide: What Savings to Expect from Claude Opus 5.5 in Claude Code**

**Are you billed by the token?** Anthropic's estimate that Claude Opus 5.5 costs about 40% less to run than Claude Opus 5 applies to typical workloads billed by token.

**Are your sessions long and heavy on context?** If so, you are in the group that Anthropic expects to see the greatest cost difference. It described these longer-running, higher-context sessions as the type of Claude Code session that had grown more prevalent in the six months before its article on Opus 5.5.

**Is the task well scoped or open-ended?** In "The cost of a task on Opus 5.5", Addy wrote that Opus 5.5 and Opus 5 finish a well-scoped task in about the same number of turns, which leaves the price cut as the only saving. Open-ended tasks are where Addy expected the biggest gap, since a model can spend many turns pursuing the wrong idea. Addy also advised measuring it, because no single number holds for every codebase.

**How much of your usage comes from the cache?** Check in Claude Code with:

```
/usage
```

The command shows how much of your usage is cached reads. Anthropic recommends three habits to keep that number up:

- Select the model when the session begins, not midway.
- Compact before stepping away, not afterward.
- For long sessions on an API key or cloud provider, set the one-hour cache lifetime.

Anthropic suggests pointing Opus 5.5 at open-ended, context-heavy work, where those habits compound.